A `skills/list` entry, as defined by SEP-2640 (the Model Context Protocol Skills Extension proposal, created 2026-04-23), is a complete manifest of one skill. A skill here is a directory of files, at minimum a `SKILL.md`, that gives an agent workflow instructions. The entry carries the skill's `frontmatter` verbatim and its full `resources` set with digests. This completeness is intentional: the entry is not a summary that a follow-up call must fill in.